**Q: What do I install and import to follow the Claude Cookbook's Pydantic tool example?**

The Claude Cookbook Pydantic tool use recipe (April 12, 2024) is written in Python and installs three things: the Anthropic SDK, Pydantic, and Pydantic's email extra. It then imports the pieces it needs, creates a Claude API client and names the model:

```python
%pip install anthropic pydantic 'pydantic[email]'

from anthropic import Anthropic
from pydantic import BaseModel, EmailStr, Field

client = Anthropic()
MODEL_NAME = "claude-opus-5-5"
```

Each Pydantic import has a job later in the recipe. `BaseModel` is the parent class of the models, `EmailStr` types the author's email address, and `Field` sets the limits and default for the note's priority. `MODEL_NAME` is passed as the `model` argument in both `client.messages.create` calls.